**Q: I only wanted to check my Telegram bot's status, and Claude asked whether everyone who should reach me was on the list. Why the question?**

The `/telegram:configure` skill in the Telegram plugin (Anthropic's claude-plugins-official repository) tells Claude to show the allowlist of approved senders and ask whether that is everyone who should reach you through the bot. Your situation decides what follows:

- **Yes, and the policy is still `pairing`:** Claude proactively offers to run `/telegram:access policy allowlist`, so nobody else can trigger pairing codes.
- **People are missing:** they DM the bot, you approve each with `/telegram:access pair <code>`, and you run the skill again to lock down.
- **The allowlist is empty and you haven't paired yourself:** you DM the bot first to capture your own ID.